A board game shop wants a short summary of each rulebook on its product pages. The rulebooks are PDFs, and the C# developer already holds each one as a base64 string but is unsure how to attach it to a Claude request or which type labels to fill in.

PDF input on the Claude API covers this. With the C# SDK, he builds a user message whose content is a `List<ContentBlockParam>` holding a document block and a text block with the instruction:

```csharp
new UserMessageParam {
    Content = new List<ContentBlockParam> {
        new DocumentBlockParam { Source = new Base64PdfSource { Data = base64String } },
        new TextBlockParam { Text = "Summarize this PDF" },
    },
}
```

He supplies only `Data` on the source object. `Base64PdfSource` sets `MediaType = "application/pdf"` and `Type = "base64"` automatically.